**Fixing `The provided model identifier is invalid`**

`The provided model identifier is invalid` clears once Claude Code uses a model ID that Amazon Bedrock offers in your region. The fix takes two steps:

1. List the region's IDs from your shell. This command needs the `bedrock:ListInferenceProfiles` permission.

```bash
aws bedrock list-inference-profiles --region your-region
```

2. Swap the invalid ID for one in the list, either where you set the model or in your pinned model variables.